For TikTok Ads, the growth-pulse skill in Anthropic's Small Business plugin has Claude use the native connector and its `report_integrated_get` call. The pull covers spend, impressions, clicks, results and cost per result for each campaign, taking the last 7 days against the prior 7. The skill includes this data so that paid spend sits beside the sales it claims to drive.